Raj has just joined the accounts team at a publishing company whose Claude Console organization is on monthly invoicing through Anthropic's Sales team. He is drawing up the payment calendar and needs to know what the bill will include, when it arrives and who sends it.

On monthly invoicing, Anthropic aggregates the organization's usage across API calls, Console usage and any other services associated with the account. That total is billed at Anthropic's standard pay-as-you-go pricing. The invoice comes from Stripe at the end of each calendar month, and Raj pays it by entering the company's payment details in Stripe. If he wants a view before the invoice lands, the Billing page of the Claude Console (platform.claude.com/spending/billing) shows the charges for the current billing period.